**Where Claude Code substitutes and exports plugin path variables**

`${CLAUDE_PLUGIN_ROOT}`, `${CLAUDE_PLUGIN_DATA}` and `${CLAUDE_PROJECT_DIR}` reach a Claude Code plugin's components in two ways. Claude Code substitutes them as text in skill, command and agent content, in hook and monitor commands, and in MCP and LSP server configurations. It also exports them to hook, MCP and LSP processes. This MCP server configuration relies on substitution:

```json
"mcpServers": {
  "telegram": {
    "command": "node",
    "args": ["${CLAUDE_PLUGIN_ROOT}/server.js"]
  }
}
```